# How to check and launch the Rust MCP tutorial client

The Rust client from the Model Context Protocol (MCP) "Build an MCP client" tutorial is a terminal chatbot that links Claude to an MCP server. These steps take a freshly written `src/main.rs` to a working chat.

**1. Confirm the scope of every item.** Rust accepts these items in any order, but each must sit in the right place:

- Inside the single `impl MCPClient` block: `new`, `validate_tool_output`, `connect_to_server`, `process_query`, `request_model`, `chat_loop` and `cleanup`.
- Inside `impl Message`: `user` and `assistant`.
- Outside both blocks, as free functions: `block_type`, `main` and `convert_tools`.

**2. Check formatting and compilation.**

```bash
cargo fmt --check
cargo check
```

**3. Pass the server command.** After `cargo run --`, write whatever you would normally type to start the server.

```bash
# Python server
cargo run -- python path/to/server.py

# Node.js server
cargo run -- node path/to/build/index.js

# Executable server
cargo run -- path/to/server-binary
```

If you type only `cargo run`, the client shows its usage message and exits.

To use the Rust weather server from the MCP server quickstart, build that server first, and then run something similar to this:

```bash
cargo run -- ../weather-server-rust/target/debug/weather
```

**4. Read the startup line.** The client starts the server, connects to it, and reports the negotiated protocol version along with the tools on offer. For the weather server the line looks like this:

```text
Connected over protocol 2026-07-28 with tools: ["get_alerts", "get_forecast"]
```

**5. Chat.** With `ANTHROPIC_API_KEY` set, an interactive session opens in which you enter queries, watch tools execute and read Claude's responses. Without the key, the client stops after the startup line and explains how to set it.